Two to three weeks is how long Anthropic said a senior analyst would typically need for a commercial due diligence task that evaluates a potential acquisition. Anthropic used that task in its February 5, 2026 finance article to compare first-pass outputs from Claude Opus 4.5 and Claude Opus 4.6, saying the newer model got structured outputs such as spreadsheets and presentations right more often on the first pass. For measuring deliverable creation, Anthropic relies on its Real-World Finance evaluation together with GDPval-AA, a measure of complex knowledge work.